A tester on a museum audio-guide project asks the script generator how long a tour narration will take to write, and Claude Sonnet 5.6 answers by citing how fast it writes. The developer searches her prompts for that figure, finds nothing, and tries blanking the system prompt to make it stop.

The text comes from the API. For Claude Sonnet 5.6, the API adds a short note to the system prompt that states the model's approximate writing speed, and the model uses it for rough time estimates. Claude Sonnet 5.6 receives the note even when the request has no system prompt, and no request parameter turns it off.

Removing the system prompt therefore changes nothing here. The developer should expect that Claude Sonnet 5.6 might mention its speed or repeat the note, and treat that as known behavior.